A company that wants Claude to search its enterprise knowledge graph, update that graph and manage the relationships between its customers and products can find a plugin for this in the Claude marketplace on claude.com. That plugin is DevRev, and it works by letting Claude interact with the user's own DevRev workspace. Its marketplace page offers an "Add to Claude" link.